# Decision Guide: Which Dazzer Skill Applies?

The Dazzer plugin in the Claude plugin marketplace supplies a memory for AI tools and seven skills that hold Dazzer's rules for using it: `using-dazzer`, `capturing-what-settles`, `checking-before-answering`, `handing-over-documents`, `keeping-your-place`, `saving-and-correcting` and `talking-with-the-person`. This guide matches four situations to the skill that, by the listing's description, covers each.

**Is a whole document involved?** Look to `handing-over-documents`, which explains how a complete document reaches the memory and how it is read back. Writing that was read is handed over along with its description, a file or folder can be sent over the web, and a document is read back quoted.

**Does a recorded claim need to change?** The relevant skill is `saving-and-correcting`. A correction replaces the earlier record instead of duplicating it, and each claim has one live answer. Subjects only gather. Each fact comes with a quoted source and with its connections.

**Has the agent been through a reset, a compaction or a fresh session?** That case belongs to `keeping-your-place`, which describes how the agent's working place lasts through any of the three. The listing says keeping that place is part of why the person installed Dazzer.

**Is output being written for someone to read?** Turn to `talking-with-the-person`. It has the reader named first, puts the answer or next action at the front, uses plain words sized to the need, and leaves out jargon and padding.